Assets that were disposed of or impaired may require a write-off, so a preparer booking depreciation should look for them. Newly added assets need a check too, confirming that each has the right useful life and depreciation method. The calculation should come from the fixed asset register or schedule, and depreciation tracking for book purposes should stay consistent with tracking for tax purposes. This guidance is from the `journal-entry-prep` skill in Anthropic's Finance & Accounting plugin.